A developer at a small consultancy is building a Linux program that joins a Zoom meeting, and she wants to change the meeting number and password without recompiling. The Zoom Meeting SDK Linux reference, part of the partner-built Zoom plugin in anthropics/knowledge-work-plugins, gives a `config.txt` format for these settings. Each line has the form `key: "value"`. The `token` key holds a JWT (JSON Web Token), and on/off settings are quoted strings such as "true" or "false".

```
meeting_number: "1234567890"
token: "eyJhbGciOiJIUzI1NiIsInR5cCI6IkpXVCJ9..."
meeting_password: "abc123"
recording_token: ""
onBehalfOf_Token: ""
GetVideoRawData: "true"
GetAudioRawData: "true"
SendVideoRawData: "false"
SendAudioRawData: "false"
```

The values above are sample data, so she replaces them with her own meeting number, token and password. The reference's CMake template copies `config.txt` into the `bin` directory next to the `meetingSDKDemo` executable.